Leila administers a city theater's website. Last year she set her preferences for ClaudeBot and Anthropic's other crawlers. Now patrons want Claude to handle tasks on the site for them, and she assumes she must undo her earlier crawler choices to make that possible.

She can leave them as they are. Preferences for Anthropic's robots, the crawlers and fetchers that include ClaudeBot, Claude-User and Claude-SearchBot, are independent of the decision about agentic browser use. That term covers some Claude products, including Claude Duet, using an Anthropic-hosted browser to complete tasks at a user's direction. The two can be managed separately.

For the patrons' request, Leila decides only whether to allow the agentic browser traffic. She identifies it by the `Claude-Agent` token in the User-Agent header and confirms it against the IP addresses listed under Claude-Agent at https://claude.com/.well-known/sail.